Most rows of a bulk import succeed, but two are refused when an e-sports league's developer loads website rules for Claude. The failing values are `localhost` and `*.com`, left over from a test configuration.

The import adds domain entries, a Bundle's allow and block rules, through the Claude Tag API, which is in beta and open to Claude Enterprise organizations only. The API turns down two shapes of name in `hosts`. One is a name without a dot, like `localhost`. The other is a wildcard placed over a top-level domain, like `*.com`.

He can screen for both before sending and replace them with accepted forms: a full name such as `example.com`, or a wildcard under a domain such as `*.example.com`. The bare `*` is a separate form meaning every host, usable only in an allow entry with no other host.